# Handover note: the agent server on Kubernetes and Amazon Bedrock

You're taking over our self-hosted Claude Managed Agents server. It runs on Kubernetes with `store.backend: postgres` and sends model calls to Amazon Bedrock. Here is what to know before you edit anything.

**The encryption key can't be replaced after the fact.** `store.credentials_encryption_key` encrypts the credentials stored in the database, and if the only copy is lost or overwritten, those credentials are gone. Setting `store.allow_unencrypted_credentials` won't get you out of this. Our database has had a key, so it needs one from now on. The key is also mandatory for Docker Compose installs, for servers that set `git.allowed_hostnames`, and for servers that store OAuth credentials without a secret manager.

**Leave the Secret's entry in place.** The Kubernetes Secret with the server's keys has to include `CMA_STORE__CREDENTIALS_ENCRYPTION_KEY`. Kubernetes installs need that entry even when its value is empty. Ours holds the real key.

**Our Bedrock API isn't the default one.**

```yaml
inference:
  provider: bedrock
  api: messages
```

`messages` is the Claude in Amazon Bedrock (`bedrock-mantle`) endpoint, which is why the server's AWS role has `bedrock-mantle:CreateInference`. The default, `invoke_model`, uses `bedrock:InvokeModel` and `bedrock:InvokeModelWithResponseStream` instead, so change the role if you change the API.

**The model ID prefix follows that choice.** We don't set `inference.model_id_prefix`, the text placed in front of every model ID. Under `messages` it defaults to `anthropic.`, and under `invoke_model` it would be `us.anthropic.`.

**Reasoning carries over between calls.** The server returns a model's earlier thinking with each call. `inference.thinking_binding`, which is `true` by default on `bedrock`, adds the `thinking.block_binding` field and the `thinking-binding-controls-2026-08-01` beta. It also works with `anthropic` and with a `gateway` in `format: anthropic-messages`. Turn it off, and models that omit thinking text by default drop their earlier reasoning with no error to warn you.